# Decision Guide: Workflow or Agent for a Claude Application?

A workflow is a structured sequence of steps that you define. An agent is Claude equipped with a goal and tools, left to figure out how to combine them. The guidance and examples here come from Claude Academy's course on Claude with Google Cloud's Vertex AI.

**Do you know the exact steps that complete the task?** If so, choose a workflow, which excels in that case.

**Is the path forward unclear?** Choose an agent. Two of the course's examples show the route changing with the conversation:

- A datetime agent is asked, "When does my 90-day warranty expire?" Claude sees that information is missing and asks when the user obtained the warranty. With the answer in hand, it calls `add_duration_to_datetime`, a tool that adds time to a given date, to work out the expiration date.
- A social media video agent can carry out "Create and post a video on Python programming" from start to finish by itself. When a user wants to pick the initial image first, the same agent can generate a sample image, show it for approval, and create the video after confirmation. Its reasonably abstract tools make both modes possible.

**Do you want one build to cover many tasks?** Agents are attractive here. You can build one, ensure that it works reasonably well, and deploy it across a wide variety of tasks.

**How much do reliability and cost matter to the project?** Weigh them before committing, because agents come with significant drawbacks in both areas.